Thariq Shihipar began editing the Claude Fable launch video from what he already knew: Claude could use code to edit videos and transcribe them. He was not sure, though, that it was accurate enough. As he recounts in his July 6, 2026 field guide to Claude Fable 5, he asked Claude to explain how transcription like Whisper worked, and whether he would be able to accurately cut out things like ums or large pauses using ffmpeg.